Java code that asks a backend object for its base URL has to use a different method name after upgrading to the Claude API SDK release for API version `2026-10-21`. The old getter, `getBaseUrl()`, has been taken off `FoundryBackend` as well as `AnthropicBackend`. With an `AnthropicBackend` the rename is the whole edit, as the returned value matches the old one. With a `FoundryBackend` you receive the URL that requests are sent to. In either case, write:

```java
backend.baseUrl();
```